**Q: I clicked through the first-run screens of the Claude Science desktop app pretty fast and don't remember what I picked. Am I stuck with those choices?**

You aren't stuck with any of them. Those screens are the setup wizard that the Claude Science desktop app shows after you sign in. It covers three things: enabling connectors and skills, setting which websites Claude can access, and choosing whether memory is on. Each of these can be changed at any time in the app's Settings.

This applies to the standalone desktop app, which has closed because Claude Science is now in Claude. Access to it ended on December 16, 2026, and on January 8, 2027 for Enterprise.